**What Mercari's ASDD and Agent Harness did for its agents**

Mercari's Agent-Spec Driven Development (ASDD) and Agent Harness turned individual-bound agents into team-shared ones, according to the description of Yu Nakai's Code w/ Claude 2026 session. The description placed this change across the SDLC, the software development lifecycle. It also said that expertise at Mercari had become trapped in individual chat logs.